Sometimes a tabletop campaign manager's sync service emits the `roll_check` tool twice unchanged, and sometimes it emits a revised version after the game master adds a house rule. The developer has started writing code to tell these cases apart and to rename revised tools.

Claude Platform's Messages API already distinguishes them. When a `role: "system"` message carries a `tool_addition` block with a `tool_definition` under an existing name, the content decides the result. An identical definition has no effect, which makes resending on a retry safe. A different definition supersedes the old one from that position onward. This is the way to change a schema, and also to move a server tool to a newer version.

Reusing the name for a different type of tool fails with a 400 `tool_name_conflict` error. The feature is in beta under `inline-tools-2026-09-15`, on supported models such as `claude-sonnet-5-5`.